A university IT developer wrote an inventory script that marks a plugin "harmless" whenever its list of parts comes back empty. One such plugin turns out to start a background command that runs throughout each session.

The script reads `components` from the Plugins API for Claude Enterprise, and that list does not include monitors (background commands that keep running during a session), LSP servers, workflows, or app settings. The better field here is `reach`, which summarizes how far a version reaches on members' machines and beyond. It counts everything that the version declares, including those four kinds.

A version with an empty `components` list can therefore have `reach` set to `privileged`, which is what a declared monitor produces when the version is not `remote`. It can even be `remote` if something else it declares makes it so. The script should classify on `reach`.